**Questions and answers: secrets and network access in @Claude identity profiles**

These answers follow the `config-guide` skill of claude-tag-troubleshoot, a Claude Code plugin in the GitHub repository anthropics/claude-tag-plugins that helps with setting up and debugging @Claude, the agent that responds to `@Claude` tags in a connected chat surface.

**What can an identity profile contain?**
A profile is a named bundle of policy with up to five parts: network rules, credentials, GitHub repository permissions, plugins, and an optional instructions addendum. The questions below cover the first two.

**What counts as a credential?**
A credential is a secret that the profile injects for the session's tools. Two examples are an API key for an MCP server and an OAuth token created by a connection.

**Can people in the conversation see those secrets?**
No. Credentials are not visible in chat.

**How far does a credential reach?**
It is scoped to the session.

**What do network rules govern?**
They govern outbound network access. Each rule is an entry that either allows or denies traffic.

**What is a network rule matched against?**
Three things are used for matching: host, path, and port.

**Is the set of rules ordered?**
Yes. A profile's network rules are ordered allow/deny entries.

**How do the two parts differ?**
Credentials supply the secrets that the session's tools use, while network rules allow or deny the session's outbound traffic. Both can be bundled in the same profile.